Every Friday, Mei's team at a robotics startup ships a new build of its internal Claude add-on, and the history of those builds lives in a text file that someone usually forgets to edit. She is writing a release pipeline in Rust and wants the organization itself to hold that history.

The Anthropic Rust SDK handles this with plugin versions, at `client.organization().plugins().versions()`. Her pipeline adds a version with `create(VersionCreateParams)`, which sends `POST /v1/organizations/plugins/{plugin_id}/versions` and returns `PluginVersion`. It looks up one version with `retrieve(VersionRetrieveParams)`, which sends `GET /v1/organizations/plugins/{plugin_id}/versions/{version}` and also returns `PluginVersion`. The history comes from `list(VersionListParams)`, which sends `GET /v1/organizations/plugins/{plugin_id}/versions` and returns `Page<PluginVersion>`.

This resource has no update or delete method, so Mei's pipeline cannot edit or remove a version through it.